You don't list browser actions one by one when you want Claude to operate your application's browser. A single nameless entry in the Messages API `tools` array covers them, and Claude gets a default set of 27 member tools from it. The entry holds only a `type`, and its value is `browser_toolset_20260801`, the identifier of the Claude Platform browser use tool. Leave `name` out:

```json
{ "type": "browser_toolset_20260801" }
```